**Q: I'm on a Max plan myself and my company uses Team. I heard Claude can now fetch complete files from Microsoft 365. My understanding is that it's coming to Max, but that on Team it depends on whether the organization is eligible. Is that correct?**

Yes. Anthropic's Claude changelog entry "Request full Microsoft 365 files" described the capability as rolling out on Pro, Max, and Ultra plans, so Max is included. For Team and Enterprise plans, the entry said it was rolling out to eligible organizations, so your company's access depends on its eligibility. In both cases it comes through the Microsoft 365 connector. The feature lets Claude ask that connector for a full file instead of only its extracted text, and it works in Claude apps that can save files.